**Time estimates from Claude Sonnet 5.6**

Time estimates from Claude Sonnet 5.6 are rough, and they draw on a note about its approximate writing speed that the Claude API adds to the system prompt. When you hand the model a task, its estimate usually assumes that the model itself will carry out the work. Plans it writes might also omit timelines and waiting periods, such as those for a rollout. A developer who needs a timeline should request one directly and state who will be doing the work.